Claude for nonprofits, Anthropic's nonprofit pricing on the Team and Enterprise plans, is open to 501(c)(3) organizations and their international equivalents, to K–12 schools, and to qualifying healthcare organizations. Four groups are excluded: government agencies, political campaigns, higher education institutions and healthcare systems.